**Decision guide: does Priority Tier apply to your Claude workload?**

Priority Tier is one of the Claude API's three service tiers, alongside Standard and Batch. Its appeal is prioritized computational resources with an uptime target of 99.5 percent. Service tiers are a legacy feature, so work through these questions before planning around it.

**Do you already have a commitment?** A commitment is the contracted capacity that unlocks the tier. If you lack one, Priority Tier is closed to you, since commitments are no longer sold. Contact Anthropic sales if you need guaranteed capacity.

**Which API runs the workload?** The Messages API supports service tiers. Managed Agents does not, so a workload built on Managed Agents cannot use Priority Tier whether or not your organization has a commitment.

**Which model do you call?** Availability is limited to seven models on the Messages API:

- Claude Fable 5
- Claude Opus 4.8, Claude Opus 4.7, Claude Opus 4.6, and Claude Opus 4.5
- Claude Sonnet 4.6
- Claude Haiku 4.5

**What does your contract say?** Look up its four terms: input tokens per minute, output tokens per minute, duration, and model version. Durations run 1, 3, 6, or 12 months, and access lasts through the contract end date. A team midway through a 6-month commitment for Claude Sonnet 4.6, for example, can compare its peak input and output rates with the two committed numbers to see how much Messages API traffic fits.

When Priority Tier does not apply, Standard is the default for everyday use, and Batch suits asynchronous workflows that can wait.